**Reading one compliance review notice from the Claude API**

*Q: I have the ID of a review notice that Anthropic sent our org. Which Claude API call returns only that one?*

Use the Get Review Notice endpoint, which belongs to the beta Compliance review notices part of the Claude API. It is a `GET` request to `/v1/compliance/review/notices/{notice_id}`, and it reads exactly one notice. A review notice is a message Anthropic sends an organization about its review cases or about the organization as a whole. Put the notice's ID, which looks like `rvn_...`, in the path:

```
GET /v1/compliance/review/notices/{notice_id}
```

An Admin API key with the `read:compliance_review_cases` scope can make this request. A successful call answers with status 200 and a `BetaComplianceReviewNotice` object.